**Q: After a `schema_enforcement_failed` stop on the Claude API, do I have to change anything before trying again? The request also uses server tools.**

You can send it unchanged. This stop reason, which models later than Claude 5.5 can return when structured output doesn't match the schema, doesn't mean your request was malformed. The request is valid, so another attempt can succeed. Discard the failed response, then resend from your own code. If you work with message threads, the second attempt goes in a new create request.

Server tools deserve some attention here. They might already have run during the failed attempt, and they can run again when you retry, so plan for them to execute more than once.